**Why does the diligence-grid template split its work across isolated workers? These are just contracts from a data room.**

The template assumes those documents may be hostile. The `diligence-grid` cookbook in anthropics/claude-for-legal treats virtual data room documents, including contracts, board minutes, side letters and counterparty uploads, as untrusted input. Its README explains that a contract uploaded by the counterparty can contain strings meant to manipulate the reviewer or the downstream toolchain. To contain that risk, the template uses four-tier isolation, which in the README's words "keeps the Write hand and the MCP hand away from the documents." The worker that can write files, `grid-writer`, never touches the untrusted documents.